A founder raising money for a small software company has new investors joining his data room and earlier ones dropping out. He wants to add people, remove people and sort them into groups while working in Claude. The Ideals plugin for Claude, whose marketplace listing names managing users among the things it does through natural conversation, lists five tools for users and groups:

- add_users_to_project
- delete_users
- create_group
- delete_groups
- get_group_details

Two of them deal with users: add_users_to_project suits the investors who are joining, and delete_users suits those who have left. The remaining three deal with groups. Their names point to making a group with create_group, looking up its details with get_group_details, and removing groups with delete_groups.